**Do Claude Code plugin downloads pass through Claude apps gateway? I noticed requests to `downloads.claude.ai` from a freshly set-up laptop.**

They bypass it. Claude Code fetches plugin marketplaces, the catalogs that list available plugins, directly from each developer's machine and not through Claude apps gateway. What you saw matches the first-run behavior. The first time a developer starts an interactive terminal session, Claude Code registers the official marketplace, `claude-plugins-official`. It downloads the catalog from `downloads.claude.ai`, and if that download fails, it clones the catalog from `github.com`. This registration can run before the developer has signed in to the gateway, and `CLAUDE_CODE_DISABLE_NONESSENTIAL_TRAFFIC=1` doesn't stop it.